The spending widget on a small nonprofit's dashboard claims that yesterday's Claude API use cost $1,250. Its volunteer developer, Owen, knows the figure is far too high for a tool that drafts a few donor letters.

His script reads the Cost API (`cost_report`), the endpoint of Anthropic's Admin API that reports financial data, and prints the `amount` field as dollars. That field is in minor units, so a day that sums to 1250 cost $12.50. The Claude Cookbook's Python example adds up the day's amounts into `bucket_cost`, keeps the raw value, and divides by 100 for US dollars:

```python
daily_costs.append(
    {
        "date": date,
        "cost_minor_units": bucket_cost,
        "cost_usd": bucket_cost / 100,  # Convert to dollars
    }
)
```

The same division applies to a multi-day total: `total_cost_usd = total_cost_minor_units / 100`. An `amount` may arrive as a string, so Owen converts it with `float(amount)` before summing.